**Q: Before we adopt the openshell-policy reference from claude-quickstarts, which parts are still untried?**

Its architecture document names several. The Claude reviewer, which serves the Discover phase where a team works out in staging what an agent needs, has not run end to end. The document lists further gaps in it: its sessions are archived right after the verdict and a failed archive is ignored, those sessions have no budget, and the reviewer agent is not pinned to a version. The Run phase, where proposals are off and the dispatcher proves every sandbox, has no demo. Admission's checks have also not run against the API.